**Trying to choose between Claude Opus 4.5 and Claude Haiku 4.5 for a tool-calling assistant. Do their thinking options match?**

They match on three points and differ on one. Both support extended thinking, the deprecated mode that sets a fixed budget with `budget_tokens`. Neither supports adaptive thinking. Both also interleave, meaning they think between tool calls, when you send the `interleaved-thinking-2025-05-14` beta.

Effort is the difference. Claude Opus 4.5 accepts effort together with the thinking budget, while Claude Haiku 4.5 has no effort support. If your assistant shares request-building code across the two, set effort only on the Claude Opus 4.5 path.